A contractor who builds booking widgets belongs to two Claude organizations, a yacht-charter firm and a camping-gear shop. He notices that the standing guidance he saved for Claude while working for one also applies in the other, even though the charter firm uses its own encryption key.

This is how those settings are scoped. Cowork **Global instructions** and the **Instructions for Claude** section of Personal preferences are set at the account level and shared across all of a user's organizations. On Claude Enterprise, customer-managed encryption keys (CMEK), which encrypt data with an organization's own key, don't cover them; both stay under Anthropic's key.

Account data for the organization's users is also under Anthropic's key, including names, email addresses, profile pictures, and device names. Guidance meant for only one client doesn't belong in either account-level setting.